A teaching assistant named Rohan has to run a lab where students make Claude answer questions about a document. His draft handout jumps between snippets in no clear order, and students keep trying to ask questions before anything has been indexed.

He can borrow the structure of the Claude Cookbook notebook "RAG pipeline with LlamaIndex" (March 1, 2024), which builds a basic pipeline for document retrieval and question answering in Python, using LlamaIndex and Claude Opus 5.5. It proceeds in six steps:

1. Set up the LLM and the embedding model.
2. Download the data.
3. Load the data.
4. Index the data.
5. Create a query engine.
6. Query.

Package installation and the API key come before step one. With the handout arranged this way, students reach the question only after the models are configured, the index exists and the query engine has been created from it.